# The session lifecycle as a Claude Code mod sees it

A mod is an extension that belongs to a Claude Code plugin. It acts through calls on `$` and listens through hooks on events. Claude Code 2.1.333 (November 30, 2026) gave mods a fuller view of how a conversation changes, loads and ends.

**Activity.** The release added a `session.state` event with three states: busy, waiting and idle. A mod that wants the value on demand reads `state` from `$.session.info()`.

**Loading.** `$.session.load` was added so that a mod can resume, clear, branch or rewind the conversation between turns. A `session.load` event arrived with it for `/resume`, `/clear`, `/branch` and `/rewind`, and a mod can veto that event. Hooks on `*` or `session.*` began hearing both `session.load` and `session.state` in this version.

**Ending.** The same version began raising `session.end` when Claude Code restarts itself, as it does on `/tui`. It also introduced the reason `unload`, which accompanies `session.end` when the mod's plugin is turned off or uninstalled.

**Continuity.** A value written with `$.state.set` and the option `lasts: "transcript"` travels with the conversation. It comes back on resume and on fork, follows a rewind, and survives compaction.

**History.** `$.session.messages({ id })` gained two uses. For the running session it reads the rows since the last compaction, each with a handle. In terminal sessions it can also read another saved session of the project.